**`span` and `location` in clinical-note-extract's FHIR export**

For each field it extracts, the clinical-note-extract skill (Anthropic's anthropics/healthcare repository) records a `span`, the verbatim text from the clinical note, and a `location`. These two items are the field's provenance, tying the value back to the note it came from. In the skill's optional FHIR export they are carried over into one of two places: `Condition.note` or a provenance extension.